**The field is called `environment_id`, so surely it needs an ID string? I saw a file path there in an `ant apply` project.**

A path is valid. In files for `ant apply` (`ant` CLI 1.30.0 or later), you can write the relative path to another resource's file wherever the Claude API expects that resource's ID. A deployment's frontmatter can contain:

```yaml
agent: ../agents/reviewer.md
environment_id: ../environments/cloud.yaml
```

The `agent` path is sent as `{type: agent, id, version}`, and the `environment_id` path is sent as the environment's ID. `ant apply` creates the resources in dependency order and fills in the real IDs, so you don't copy them between files. One case needs a newer CLI: a path under `multiagent.subagents.predefined_agents` or `multiagent.workflows.predefined_agents` requires version 1.40.0 or later.